Checking what reviewers have said, seeing a list of one's projects, and generating a new review link can all be requested from inside a Claude conversation once the dot. plugin is added. Each task has its own tool in dot.'s Claude marketplace listing: `get_feedback` for reading feedback, `list_projects` for the project list, and `create_review_link` for the link that reviewers open to leave pinned comments. Those three are the only tools the listing names.